The what-if-the-scaler-built-this skill, which comes in the "What If the Scaler Built This" plugin by Lex from SigmaStudioz, includes a step that its Claude marketplace listing calls a runaway check. This check is aimed at automation that acts alone. According to the listing, one of the things it considers is the blast radius, meaning how far the effects of a failure would reach.